**The idle events of a budget pause**

`session.status_idle` is what a Claude Managed Agents session emits when it pauses on reaching its budget cap. `session.thread_status_idle` is emitted as well, by the primary thread, and this happens even in a single-agent session, although thread status events are otherwise mostly seen in multiagent sessions. During this pause a `user.interrupt` has no effect: the event is accepted, then ignored, and it never appears among the session's events.